`setTracerProvider` and `setPropagator` appear as a pair on the `Sdk::builder()` chain used for Anthropic PHP SDK tracing. The first receives the OpenTelemetry tracer provider. The second receives `TraceContextPropagator::getInstance()`, a propagator, which is the component that puts trace context into request headers. The second call is there because OpenTelemetry for PHP, when built in code, does not register a propagator.

```php
use OpenTelemetry\API\Trace\Propagation\TraceContextPropagator;
use OpenTelemetry\SDK\Sdk;

Sdk::builder()
    ->setTracerProvider($tracerProvider)
    ->setPropagator(TraceContextPropagator::getInstance())
    ->buildAndRegisterGlobal();
```